`mount_path` on a memory store resource in a Managed Agents session (beta Claude API) is the filesystem path where the store is mounted inside the session container, for example `/mnt/memory/user-preferences`. It is output-only and is derived from the store's name. The resource's `name` (the store's display name) and `description` are snapshots taken at attach time, so editing the store's name later does not update this resource.